Getting Claude's answer after the Claude Messages API stops on a summary takes two moves: add the paused response's content to the history as an assistant message, then send a follow-up request that again includes the `compact_20260112` edit. The follow-up is necessary because the paused response contains a `compaction` block and nothing else. Empty block `content` means no summary was written, so the original messages have to stay, and a safeguard block shows up as stop reason `refusal`. The ordinary case, produced by `pause_after_compaction` in beta threshold compaction, has stop reason `compaction`.